**Update Project Tags (Claude API, beta)**

Update Project Tags is a beta Claude API endpoint that sets or removes a project's tags. It is called with the `POST` method, and `{claude_project_id}` in the path identifies the project:

```
POST /v1/organizations/apps/projects/{claude_project_id}/tags
```

The endpoint does not replace the whole set of tags. It merges the requested changes into the tags the project already has. Any key that the request leaves unnamed keeps its existing value, so a caller only has to name the keys it means to set or remove.